A bike shop owner has photos of a new e-bike on his laptop and wonders whether pointing the design at the file's location is enough to get the picture into his post.

It is not, according to the canva-creator skill in Anthropic's small-business plugin. The skill says the only value that works in an autofill image field (a template slot Canva fills through its API) is the `asset.id` of an uploaded photo. An empty string, a URL, a file path or a stale ID fails silently: Canva renders its stock landscape graphic where the bike should be.

So the skill has Claude upload each missing photo and poll the job:

```
POST /v1/asset-uploads
GET /v1/asset-uploads/{job_id}
```

Once `status == "success"`, Claude records `asset.id` from the response.